A freelance infrastructure engineer wants to detect when someone edits a client's trace export settings, and she plans to watch a timestamp. She needs to know which events move it.

In the `anthropic_beta_telemetry_destination` data source of the public-beta Anthropic Terraform provider, `updated_at` is the time of the last change to the OpenTelemetry destination's configuration or state. Its rules are specific:

- Changes to `delivery_health`, the record of recent delivery results, don't change it.
- An update that sets a header value always changes it, even when the value is the same as before.
- An update that changes the workspace list changes it.
- Adding or removing a single workspace on the destination's list doesn't change it.

Her check could therefore fire when an identical header value is set again, and it would stay silent when one workspace is added or removed.